A product designer wants a working sign-in screen to show at a review. She has a long list of rules in mind, covering empty fields, malformed entries and weak passwords, and she asks a colleague whether all of it has to go into her first request to the coding assistant.

It does not, according to Anthropic's guide "How to scale agentic coding across your engineering organization," which discusses prompting agentic coding tools such as Claude Code. The guide advises starting simple and refining iteratively: ask for a basic version, then improve it through follow-up requests. Its example runs in three steps. First comes "Create a basic user login form," followed by "add input validation," and then "implement password strength requirements." Anthropic says this sequence tends to work better than specifying everything at once.